"If we add twelve things together, we'll never know which one helped," says a developer at a piano practice app, looking at a planned update to the reference file behind its Claude-powered coach. The twelve additions cover separate topics, such as pedal markings and ornaments, each failing one or two eval cases with nothing written about it.

Normally his concern is right: eval hill-climbing on Claude Platform makes one change per round. The breadth pass, which applies minimal coverage for all uncovered dimensions at once, is a deliberate exception with three justifications. The dimensions are independent of one another. The question being asked is coverage, not attribution. And no single addition would move the score enough to measure on its own, so twelve separate rounds would not deliver the attribution he wants either.